After customers fail to turn up, a GoHighLevel user may want a list of their names, a note of who attended and who was absent, and wording that invites them to book again. The Appointment Booking for GoHighLevel plugin, available through the Claude marketplace, produces the list, the note and the rebooking message with its `handle-no-shows` skill.